**Getting Claude closer to the output you want**

When a prompt leaves everything up to the model's interpretation, Claude has to decide for itself what kind of response to produce. A prompt author can steer that decision by writing out clear guidelines for the output, or steps for Claude to follow. This practice is called being specific, and it ranks among the most effective ways of improving what Claude returns.